Building an admin panel for a university's branch campuses, a developer wants a detail screen for each special-case dialing rule and can't find the call that fetches just one. In the Zoom Phone API these are outbound calling exception rules, and the endpoint inventory in the Zoom plugin (Anthropic's knowledge-work-plugins repository) lists no GET for a single rule by ID. It lists four operations, shown here at site level:

```
GET    /phone/sites/{siteId}/outbound_calling/exception_rules
POST   /phone/sites/{siteId}/outbound_calling/exception_rules
PATCH  /phone/sites/{siteId}/outbound_calling/exception_rules/{exceptionRuleId}
DELETE /phone/sites/{siteId}/outbound_calling/exception_rules/{exceptionRuleId}
```

GET lists the exception rules and POST adds one. PATCH updates a rule and DELETE deletes it, each by `exceptionRuleId`. The list call is therefore the only listed way to read rules. These four operations repeat at the account, site, user and common area levels.